Tomás translates museum labels in bulk with Claude. His script pairs the first label he submitted with the first line of output, the second with the second, and so on. This week the text for a Roman coin ended up under a medieval tapestry.

Pairing by position is the bug. The Claude API's Message Batches results, fetched from `GET /v1/messages/batches/{message_batch_id}/results`, carry no guarantee of arriving in the order the requests were sent. Each result line includes a `custom_id`, the ID the developer gave that request, and this field is how a result is matched to its request. Tomás builds a lookup in Python instead:

```python
import json

with open("results.jsonl") as f:
    by_id = {r["custom_id"]: r["result"] for r in map(json.loads, f)}

coin_result = by_id["label-roman-coin"]
```